Lena manages cloud capacity for a software agency whose developers start many coding tasks on some afternoons and almost none overnight. She does not want machines sitting up when there is nothing to do.

The on-demand mode of Claude Code self-hosted environments fits this pattern. Self-hosted environments run Claude Code sessions on the organization's own infrastructure through runners, processes that pick up sessions and start a Claude Code process for each. In on-demand mode, a component called the orchestrator watches for queued sessions, starts a runner as sessions arrive, and stops runners when work finishes. Capacity tracks demand as a result. Lena should note one cost of this choice: Anthropic says the team operating the environment has to run the orchestrator when on-demand mode is used. The other mode, fixed, keeps a set number of runners going.